**A `thinking` block that `thinking_tokens` does not cover**

Looking at `thinking_tokens` to measure Claude's notes between tool calls will miss them, because those notes are not part of that figure. Counting the visible words misleads as well, as the client sees a summary. On supported models like Claude Opus 5.6, the whole unsummarized note goes into `usage.output_tokens`. The rule applies to progress updates, a Claude API beta.